**What hangs off a phone role in the Zoom Phone API, and what can I do with it?**

A Zoom Phone role has two sub-resources, members and targets, and each supports GET, POST and DELETE for listing, adding and deleting. The Phone reference in the Zoom plugin of Anthropic's knowledge-work-plugins repository gives these paths and operation IDs under its Phone Roles tag:

```
GET    /phone/roles/{roleId}/members   ListRoleMembers
POST   /phone/roles/{roleId}/members   AddRoleMembers
DELETE /phone/roles/{roleId}/members   DelRoleMembers
GET    /phone/roles/{roleId}/targets   ListPhoneRoleTargets
POST   /phone/roles/{roleId}/targets   AddPhoneRoleTargets
DELETE /phone/roles/{roleId}/targets   DeletePhoneRoleTargets
```

All six paths take only `{roleId}` as a path variable, including the two DELETE calls. They are relative to the base URL `https://api.zoom.us/v2`.